**`AsAny()` and `BetaTextBlock` in tool runner output**

`AsAny()` lets a Go type switch narrow a content block to its concrete type. It is how text is read from the final `*BetaMessage` that the Anthropic Go SDK's beta tool runner returns from `RunToCompletion`. Loop over `message.Content`, switch on `block.AsAny().(type)`, and match `anthropic.BetaTextBlock` to reach `block.Text`. The case must name the Beta-namespace type `BetaTextBlock`, not `TextBlock`.

```go
for _, block := range message.Content {
    switch block := block.AsAny().(type) {
    case anthropic.BetaTextBlock:
        fmt.Println(block.Text)
    }
}
```